The validate-data skill in Anthropic's Data Analyst plugin has Claude assess visualizations when the analysis under review contains charts. Claude checks that axes start at appropriate values, which means zero for bar charts, that comparison charts share consistent scales, and that titles accurately describe what is shown. It then asks whether the visualization could mislead a quick reader and whether truncated axes, inconsistent intervals or 3D effects distort perception.